**Questions and answers: avoiding false mismatches in data-consolidate**

The `data-consolidate` skill in the Claude for Manufacturing plugin classifies every key that fails to match when plant data is joined. Several of its instructions to Claude govern what enters the join in the first place.

*Why might the skill decline to join two sources?*
Their date windows may not overlap meaningfully. The skill shows every source's last refresh timestamp and coverage window before any join or figure, and it refuses the join in that case because the result would be "a dataset full of manufactured mismatches." It calls a stale export the normal failure, not the exotic one.

*What happens if the ERP has no production work orders?*
Where the profile's ERP scope marks them as MES only, identity is taken from the export of the MES, the system that supplies actual production output, and this is stated once. The skill never lists every MES row as unmatched against an ERP that holds no work orders.

*What if a connector and an export both cover the same entity?*
Key overlap is checked first. Zero or low overlap indicates that the two do not describe one system. Claude asks which is authoritative, or reads the profile's *Source of truth* line, then joins that one and sets the other aside by name. Merging them is forbidden, and so is reporting all records of one as unmatched against the other.

*Can a connector return incomplete data without warning?*
The skill says an Infor M3 search ends at about 30 rows with no notice. It therefore pulls M3 data in slices until a slice comes back with fewer, following `shared/erp-connectors.md`.

*Is a wider ERP pull safer?*
No. Going beyond the window that the files cover creates Class 7 mismatches, one of eight classes, out of nothing.